An event ticketing company runs its Claude Enterprise MCP tunnel on three machines with Docker Compose. A developer needs to rerun setup and has drafted a loop that runs the same command on every machine for consistency.

That loop should be dropped. On Docker Compose, MCP tunnel setup is run only on the first host. On an added host, setup can add a second certificate authority (CA) to the tunnel and replace that host's certificate.

So she identifies which of the three machines is the first host and runs setup there alone, from the install's deployment directory. The other two are added hosts. When one of them needs its certificate put back, for example after losing its `data/` directory, she copies the certificate from the first host. The exception is an install that uses its own server certificate, which is copied in on any host.